Each round, Amara adds more rules to the instructions her agent uses for formatting recipes at a cookbook publisher. The file has tripled in length, and the share of passing checks hasn't moved in three rounds.

The guideline for Agent Skills is to keep the skill lean, because fewer, better instructions often outperform exhaustive rules. Amara should read the execution transcripts, the full logs of what the model did in each eval run. Where they show wasted work, such as unnecessary validation or unneeded intermediate outputs, she removes the instructions that cause it. Pass rates that plateau despite more rules suggest the skill may be over-constrained. She can try removing instructions, rerun the test cases, and see whether results hold or improve. The same guideline belongs in her prompt when an LLM proposes changes to `SKILL.md`.